To find which scopes a Zoom endpoint requires, a developer should consult the `zoom-rest-api` references for that endpoint, and for role-based access control (RBAC) and scope validation strategies, the file `general/references/authorization-patterns.md`. Looking scopes up in this way replaces guessing, which the Zoom plugin's Token and Scope Troubleshooting guide rules out. That plugin is a partner-built Claude plugin in Anthropic's knowledge-work-plugins repository.